`{"type": "web_search_20260318", "name": "web_search"}` is a complete Messages API tool entry for web search with dynamic filtering, the feature in which Claude writes and runs code to trim search results before they enter the context window. In the Python SDK call below, `tools` holds that single entry. The Claude API provisions the code execution that filtering needs automatically, so no code execution tool is listed. Dynamic filtering works with Claude 4.6 and later models and Claude Mythos Preview.

```python
client = anthropic.Anthropic()

response = client.messages.create(
    model="claude-opus-5-6",
    max_tokens=4096,
    messages=[
        {
            "role": "user",
            "content": "Find this week's mortgage rates and compare 15-year with 30-year terms.",
        }
    ],
    tools=[{"type": "web_search_20260318", "name": "web_search"}],
)
print(response)
```